When only one recorded change to a memory is needed, Anthropic's beta API can fetch that memory version by its ID. The caller fills in the memory store's ID first and the version's ID last, then sends the request with the GET method.

```
GET /v1/memory_stores/{memory_store_id}/memory_versions/{memory_version_id}
```

This endpoint is named Retrieve a Memory Version.